Claude Code skills, as defined in the skills reference file of the claude-automation-recommender skill, are packaged expertise made up of workflows, reference materials and best practices. That reference file ships in the claude-code-setup plugin in Anthropic's anthropics/claude-plugins-official repository on GitHub. A skill specific to one project is created as a `SKILL.md` file inside its own named folder:

```
.claude/skills/<name>/SKILL.md
```

Here `<name>` stands for the name of the skill.